Pairing web search with code execution in one Claude API request can change the shape of the output that a Go program receives. Version `web_search_20260209` and later ones list code execution in `AllowedCallers` by default, and any other tool in the request that lists it has the same effect. In that situation the Anthropic Go SDK may deliver a `CodeExecutionToolResultBlock` instead of the `BashCodeExecutionToolResultBlock` that `CodeExecutionTool20260521Param` returns.

```go
if b, ok := block.AsAny().(anthropic.CodeExecutionToolResultBlock); ok {
    fmt.Println("alternate block, type:", b.Content.Type)
}
```